# Two ways to build on Claude Platform

Claude Platform lets a program call the same Claude models that are used in claude.ai and Claude Code. A developer reaches those models through one of two products, the Messages API or Claude Managed Agents. They differ in who operates the machinery around the model.

That machinery has three parts. The *tool loop* is the cycle of running tools for the model and returning their results. *State* is the record of the conversation so far. The *sandbox* is the environment in which the agent's work executes.

## The Messages API

The Messages API is direct access to Claude models. All three parts belong to the developer, who writes the tool loop, manages the conversation history and brings a sandbox. This arrangement is best for single-turn responses and for applications that want low-level control.

## Claude Managed Agents

Claude Managed Agents is a prebuilt agent harness running on managed infrastructure. Anthropic runs the tool loop, along with multiagent orchestration. State lives in sessions, which keep history and files on the developer's behalf. For the sandbox there are two options: a Linux container that Anthropic hosts, or a self-hosted sandbox. The product is best for complex, long-running agents.

## Applying the distinction

A feature that sends one prompt and displays one answer fits the Messages API, as does a system whose authors want to write every step of their own loop. An agent that works through a long, many-step job and accumulates files along the way fits Claude Managed Agents.